**Where do I put the image URL?**

*Total beginner question. My tool finds a picture online and I want Claude to look at it. Which field of the image block takes the link? I'm using the Claude Agent SDK.*

Image blocks have no URL field. In a custom tool result, the block holds the picture itself: the bytes travel inline, encoded as base64 text in the `data` field.

For a picture hosted at a URL, your handler does the download. Fetch the URL, read the bytes from the response, base64-encode them, and return them in a block with `type: "image"` and the required `mimeType`. The steps are the same in Python and TypeScript.